Marcus writes firmware, and the proposals Claude Code gives him are usually right except for a step or two. His habit is to reject the proposal, type a paragraph describing which step to reword, and wait for a revised version. He would prefer to fix the wording himself.

Claude Code has a shortcut for this in plan mode, the permission mode in which Claude explores the code and writes a plan before starting work. Pressing `Ctrl+G` opens the proposed plan in his default text editor, where he can change it directly before Claude proceeds.

So when the plan is presented, Marcus presses `Ctrl+G`, deletes the step he doesn't want and rewrites the one that was vague. He still decides how to continue at the approval prompt, for example with **Yes, manually approve edits** to review each edit individually.